**Block, page and question tools in the Tally plugin**

The Tally plugin for Claude, a marketplace plugin for creating Tally forms, includes nine tools whose names refer to blocks, pages or questions.

- Blocks: `create_blocks`, `configure_blocks`, `list_blocks`, `move_blocks`, `remove_blocks`
- Pages: `remove_pages`, `reposition_pages`
- Questions: `remove_questions`, `reposition_questions`

Blocks have five tools, while pages and questions each have two, one named for removing and one named for repositioning.